**ISO codes instead of symbols in month-end figures**

An Australian-dollar business running a month-end close in Anthropic's small-business plugin sees its profit and loss amounts in the number format `"AUD "#,##0.00`. The equivalents for other currencies include `"GBP "#,##0.00` and `"USD "#,##0.00`. In each case the prefix is the business's own ISO currency code, because Claude is told never to use a symbol on its own. Any amount below zero appears in red. These rules belong to the P&L sheet of the month-end-prep skill's close packet.